The +15 points that the lead-triage skill in Anthropic's small-business plugin awards for an urgency keyword such as "ASAP" or "deadline" depend on reading what a note says. A count is not enough: `num_notes` reveals only that a note is there. According to the skill's HubSpot reference, pulling contact properties never returns note text, since HubSpot stores note bodies as engagements. Claude has to follow the contact → notes association and read `hs_note_body`.